An email titled "Invoice for March" is never sent to Claude for meeting extraction in the Claude Agent SDK email agent demo, while one titled "Weekly Sync" is. The difference comes from a keyword check on the lowercased subject line, which must contain "meeting", "schedule", "call" or "sync". The body is not part of that check, so an invitation whose subject lacks all four words is skipped. This early exit, written as `if (!hasMeetingKeywords) return;`, sits ahead of the `context.callAgent` model call in the demo's TypeScript listener named Meeting Request Extractor.